# How Claude Divides and Connects Work in Projects

Three entries in the Claude changelog deal with how work is split up and how separate pieces of work communicate. Two of them use the term "parallel threads," meaning lines of work that run side by side.

The first concerns the new Projects. The changelog characterizes it as the place "where Claude runs related work as parallel threads," and it reports that the new Projects is now in beta on Team and Enterprise plans.

A second entry sets out the division of labor between the person and Claude: "Describe what needs to get done and Claude manages the work: it scopes, runs parallel threads, reviews, and assembles." The user's part is the description of the job. Claude's part has four named activities, which are scoping the work, running parallel threads, reviewing, and assembling. Running threads in parallel is therefore one piece of what Claude manages, alongside the other three.

The third entry moves from threads to whole projects. Under the heading "Projects can now message each other," the changelog says that a user can let one project message their other projects. The user is the one who allows this, and the projects being messaged are that user's own. This capability is in beta on Pro, Max, and Ultra plans, a different set of plans from the Team and Enterprise plans named for the new Projects beta.